A graduate student writing about long-running agents wants an example of how one keeps track of whether it should keep going, run a single time, clean up, wait or stop. Anthropic's riv2025-long-horizon-coding-agent-demo, an archived repository built for AWS re:Invent 2025, models this as a state machine.

The agent has five states:

- `continuous`
- `run_once`
- `run_cleanup`
- `pause`
- `terminated`

They are managed through a file named `agent_state.json`. Two functions in `claude_code.py`, the roughly 2000-line session manager, handle the transitions: `read_agent_state()` and `write_agent_state()`. For further reading, the student can open `state_management.txt` in the repository root, the reference document for the agent state machine.